The code review looked fine: a language-learning app's backend asks for the event feed on one line and posts the learner's essay on the next. Yet the tutor agent's earliest corrections still go missing, as though nothing was listening.

Nothing was. In the C# SDK for Claude Managed Agents (beta), plain `client.Beta.Sessions.Events.StreamStreaming` makes no connection when it is called. It connects once the code begins reading from it, which in this app happens after the essay has been sent. Because a stream delivers only later events, whatever happened in that gap is absent.

To have the stream open ahead of a send, call the same method through `WithRawResponse` and await it:

```csharp
var events = client.Beta.Sessions.Events;
using var stream = await events.WithRawResponse.StreamStreaming(session.ID);
// Send the user message now, then read with stream.Enumerate().
```